**Vendor proposal comparison with Claude**

Claude can compare competing vendor proposals in a chat conversation. The user uploads the proposals and explains what matters for the decision. Claude then reads each proposal completely, extracts the pricing and terms, and identifies the differences that bear on the choice. The output is a comparison spreadsheet that places the vendors side by side. A buyer weighing three payroll providers, for example, uploads all three proposals and names criteria such as monthly cost and contract length.